**Idempotent resume in the hill-climbing eval runner**

Resume in the eval runner used by `/claude-api hillclimb`, the loop for iteratively improving a Claude-powered app, is idempotent at the (case, rep) level. A case is one eval item, and a rep is one repetition of it. Running the same command again continues from where the earlier run stopped. This covers two situations: the runner was stopped on reaching its `timeout`, or the round's results file, `vN/results.jsonl`, holds fewer rows than expected.